A platform engineer at a podcast transcription company inherited an AWS account and cannot tell whether a predecessor finished preparing it for Claude. She is wary of misreading an error if the work was already done.

For Claude Platform on AWS, the setting in question is outbound web identity federation, the STS capability that lets the gateway mint a JWT for Anthropic. It is switched on once per AWS account with the AWS CLI:

```bash
aws iam enable-outbound-web-identity-federation
```

A response of `[ERROR] (FeatureEnabled) ... already enabled` looks like a failure, but it means the account has the setting on and she can continue. A second command confirms the state and returns the account's issuer URL:

```bash
aws iam get-outbound-web-identity-federation-info
```